`vault_ids` is the field through which a Claude Managed Agents deployment is given its credential vaults. It takes vault IDs rather than a file reference. For that reason the daily-brief quickstart in anthropics/claude-quickstarts ships the field empty in `deployment.md`:

```yaml
vault_ids: []
```

The quickstart's vault, defined in `vault.yaml`, holds the Slack and GitHub credentials. After the `ant apply` command creates that vault, the script `agents/setup.sh` takes its ID from `claude-lock.json` and writes it on the `vault_ids` line.